**Blaze SQL: a database plugin for Claude**

Blaze SQL, also spelled BlazeSQL, is a plugin listed in the Claude marketplace. According to its listing, it lets Claude query a database or data warehouse "with all the necessary context to get the correct answers." The description therefore pairs two things: access to the data, and the context that is meant to make the answers accurate.

The summary line at the top of the listing names three qualities that accompany those queries, which are shared context, governance and observability. The same line says that the plugin works in Claude dashboards.

A longer passage of the listing builds a larger claim on similar ground. It says that context management, observability and comprehensive access controls together let BlazeSQL turn Claude into "an enterprise-ready AI Data Analyst." The stated purpose is reliable self-service across an entire company. This wording is the listing's own description of the product.

Querying is only part of what the listing describes. It also presents BlazeSQL as a comprehensive Business Intelligence layer, meaning a layer for analyzing and reporting on company data. In that role, the listing says, BlazeSQL enables visualization, dashboards, advanced statistical analysis, predictive analytics and scheduled reports. Custom reports come in two formats, PDF and interactive HTML.